**Two Routes to a Call in the Vapi Plugin: Connector and Direct API**

The Vapi plugin in the Claude marketplace is for building, testing and managing Vapi voice AI agents from Claude. Its listing describes two ways that a call can be made: through the Vapi connector that comes with the plugin, or as a direct API call. The intended treatment is the same for both, but the listing words the two cases differently.

| | Through the Vapi connector | Direct API call |
|---|---|---|
| User's approval | Needed | The skills tell Claude to do the same as on connector calls |
| Opening of the call | Says that an AI assistant is calling on the user's behalf | The skills tell Claude to do the same as on connector calls |
| How the listing states it | As a description of how these calls work | As an instruction from the plugin's skills to Claude |

For connector calls, the listing says outright that they need the user's approval and that they start with the statement about an AI assistant calling for the user. For direct API calls, the matching behavior comes from the plugin's skills, which direct Claude to follow the connector's practice.

Recording is covered by a further instruction. The Vapi skills tell Claude to let people know when a call is recorded.